Some conversations at an advertising agency begin as a claude.ai chat and continue in a session in the cloud. The developer of the agency's export tool has sketched a step that stitches the two halves together.

No stitching is needed. The Compliance API chat endpoints, available to Claude Enterprise organizations only, return chats in the unified Claude experience like any other chat, so a chat that continues in a cloud session comes back as one chat.

The parser does need to handle more than text. In the response from `GET /v1/compliance/apps/chats/{chat_id}/messages`, Claude's work in the session appears in each message's `content`:

- A `tool_use` block gives the tool's `name` and `input`.
- A `tool_result` block gives the output, matched to its call by `tool_use_id`. It can also hold connector text kept in a file.

Coverage has limits: there are documented exceptions that chat messages do not return.